Picture two teams asking how much prompt caching could save on their Claude API spend. The first hears a ceiling expressed as a percentage of its current bill. The second hears only that caching is, say, the "largest" of the options. The difference lies in the evidence. The second team supplied request-building code and nothing else: no logs, no usage and cost reports, no bill total. The first team's application had been recording `response.usage` for each request.